**Q: A colleague's Claude Code settings use `additionalMarketplaces`, while mine use `extraKnownMarketplaces`. Did one of us get the key wrong?**

Neither of you did, as long as the installed version is recent enough. Claude Code 2.1.232 (August 13, 2026) began accepting two friendlier aliases for the plugin marketplace settings:

| Alias | Original setting |
|---|---|
| `additionalMarketplaces` | `extraKnownMarketplaces` |
| `allowedMarketplaces` | `strictKnownMarketplaces` |

Your colleague's key is therefore another name for yours. Keep the pairing straight: "additional" stands for the "extra" setting, and "allowed" stands for the "strict" one. Because the aliases arrived in 2.1.232, run `claude --version` before relying on them.